**Q: Our trial won't enroll children or elderly patients. I assume we can just list the age cutoffs in the exclusion criteria and move on, right?**

No, not if you follow the NIH-FDA Phase 2/3 clinical trial protocol template included in the clinical-trial-protocol skill of Anthropic's anthropics/healthcare repository. Section 5.2 Exclusion Criteria says that when specific populations are excluded, such as elderly or pediatric populations, women or minorities, the protocol must provide a clear and compelling rationale and justification. That rationale has to establish that inclusion is inappropriate with respect to the health of the participants or the purpose of the research. The template also instructs you to include a statement regarding equitable selection, or the justification for excluding a specific population.